**Advisor tool on Anthropic-managed Google Cloud: count by family**

The advisor tool, which has an executor model consult a higher-intelligence advisor model mid-generation, lists 18 models for the Messages API (beta) on Claude Models on Google Cloud (Anthropic managed):

- Claude Opus: six (4.6, 4.7, 4.8, 5, 5.5, 5.6)
- Claude Sonnet: four (4.6, 5, 5.5, 5.6)
- Claude Fable: three (5, 5.1, 5.2)
- Claude Mythos: three (5, 5.1, 5.2)
- Claude Haiku: two (4.5, 5.5)